An operations manager at a small logistics firm already spends his day chatting with Claude. He would like to learn its features without switching to a separate browser tab and hunting through a catalog of lessons.

The Claude Academy connector, listed in the claude.com marketplace, brings Anthropic's free learning site, Claude Academy, into the conversation. Once he adds it to Claude, he can search, read, and work through Claude Academy courses and tutorials from inside Claude. He asks in plain language. He might tell Claude to find a course on a topic he cares about, to list what is available for a product such as Claude Cowork, or to walk him through a tutorial step by step. Each of those three requests is one that the connector's marketplace listing suggests.